An administrator at an architecture firm set up an early trial that lets Claude reach the firm's project archive. Now she wants the current version, yet the settings page in claude.ai looks sparse and gives her no obvious next move. She is looking at an MCP tunnel in Claude Enterprise, under **Organization settings > Tunnels**.

When that page has no **Connect tokens** section and no banner, the tunnel is a research preview tunnel in an organization that lacks access to MCP tunnels. Research preview access doesn't carry over. Her next step is to ask the firm's Anthropic account team for access to MCP tunnels. After that she checks the tunnel's page again, because what it then shows determines the migration path. The research preview tunnel keeps working in the meantime.